**I'd like a hands-off pipeline: an agent checks our docs for broken links weekly, and my server hears about it. Which Claude Managed Agents pieces do I combine?**

Combine a scheduled deployment with a webhook. A scheduled deployment runs an agent on a cron schedule, so the agent starts its sessions by itself. A weekly schedule takes care of launching the link check.

Webhooks handle the second half. They send notifications to your HTTPS endpoint when events occur in your Managed Agents resources, and a change in a session's status is one such event. Your server needs an HTTPS endpoint to receive them.